`issuer_url` and `name` are two read-only String attributes of the `anthropic_federation_issuer` data source in the Anthropic Terraform provider. The first holds the value of the `iss` (issuer) claim, and incoming JSON Web Tokens (JWTs) must match it exactly. The second is a slug identifier that an admin chose for the issuer.

```hcl
output "issuer_url" {
  value = data.anthropic_federation_issuer.example.issuer_url
}
```